**Three Opus, three Sonnet and one Haiku model on Foundry**

Seven Claude models can set their own reasoning depth per request when Azure hosts them in Microsoft Foundry. The Opus family supplies versions 4.8, 5 and 5.5, the Sonnet family supplies 5, 5.5 and 5.6, and Claude Haiku 5.5 is the seventh. Calls go through the Messages API. This set is the list of models for adaptive thinking on Microsoft Foundry (hosted on Azure).